**How to set up Claude Code on a very large monorepo**

A monorepo is a single repository that holds many packages or subsystems. According to Anthropic's December 17, 2026 article "The path to an AI-native SDLC: where and how to start," Claude Code works on a very large one, but a larger repo needs more careful setup. The steps below gather the article's recommendations.

1. **Narrow the scope.** Pick one package or subsystem to begin with.
2. **Launch from the right place.** Start Claude in that package's directory. It then loads the local CLAUDE.md, the file of instructions that Claude follows in that area, along with the shared file at the root.
3. **Split the checks.** Each area should have test and lint commands of its own.
4. **Time the tests.** The article's general advice for preparing any codebase for agents is to measure how long the test command runs. Past about two minutes, look for a faster subset that covers the area you intend to change.
5. **Fence off code that Claude should not read.** Prevent reads of generated code and vendored code.
6. **Help Claude find symbols.** Add a code intelligence plugin, which lets Claude locate symbols without a file scan.
7. **Handle wide changes deliberately.** When a change crosses packages, plan it before starting and keep the work in one session.
8. **Assign ownership.** The shared setup should have one owner.

For the settings themselves, the authors point readers to the large codebase guide, and they refer to their post on large codebases for rollout and ownership.